**We run Claude Code through Bedrock with telemetry switched off. Do MCP tasks work for us in the terminal?**

Yes, as of Claude Code 2.1.319. An MCP task is a tool call that an MCP server runs as a task, and Claude Code moves it to the background and tells Claude the result when it finishes. Version 2.1.319 changed MCP tasks to work in the terminal without feature-flag fetching. That covers Bedrock, Vertex, Foundry, LLM gateways and setups with `DISABLE_TELEMETRY`, so your configuration qualifies on two counts.

If you would prefer not to use MCP tasks at all, turn them off with an environment variable:

```bash
CLAUDE_CODE_DISABLE_MCP_TASKS=1
```